Hoping to be asked about every subagent launch in Claude Code, Kwame wrote the ask rule `Agent(model:*)`. Some launches went past it, and he suspected a stray space next to the colon.

The space is harmless, since whitespace around the colon is ignored in a `Tool(param:value)` rule, the form that denies or prompts based on an input parameter. The real cause is omission. A parameter left out of the call is never matched, so `Agent(model:*)` doesn't match a call that leaves `model` unset. On most tools `*` in the value is a wildcard for any sequence of characters, which is why `Agent(isolation:*)` matches any explicit isolation value. Without `*`, the rule must match the parameter's whole value. To cover all uses of the tool, Kwame writes the bare name `Agent` as his ask rule.